**Q: Sonnet or Opus for a financial model where one assumption ripples through four tabs?**

Choose Opus 5.5. Inherited financial models with cross-sheet dependencies, where changing one assumption cascades through several tabs, benefit from the deeper reasoning of Claude Opus 5.5. The gains are fewer formula errors, better pattern recognition, and polished output files that keep working formulas, formatting and annotations intact. The cost is extra time per response. Sonnet handles simple spreadsheets well, so the recommendation to pick Opus 5.5 applies specifically to complex models with dependencies across sheets, not to every spreadsheet task.